**I'm new to MCP and learn best from examples. What does a header mismatch error actually look like on the wire?**

Under the Model Context Protocol (MCP) Streamable HTTP transport, revision 2026-07-28, a server rejecting a request for header validation failure returns HTTP `400 Bad Request` with a JSON-RPC error body like this:

```json
{
  "jsonrpc": "2.0",
  "id": 1,
  "error": {
    "code": -32020,
    "message": "Header mismatch: Mcp-Name header value 'foo' does not match body value 'bar'"
  }
}
```

The code `-32020` is `HeaderMismatch`. In this example the client sent an `Mcp-Name` header of `foo`, but the corresponding value in the JSON body was `bar`, and the `message` text spells out both the header and the two conflicting values. The same code also covers required headers that are missing or malformed.